The option to save a login in Claude, the "Save for next time" checkbox on the sign-in form, may not appear for several reasons. The site may be one that can't be saved, or saved logins may not have reached your account yet, since they are in beta and rolling out gradually on Pro, Max, and Ultra plans in the US. Some browsers and older apps also can't use passkeys for this feature, so try updating or using Claude on the web.